**Am I right that the Remesh connector for Claude covers a whole study, start to finish, and isn't only for reading results?**

Yes. According to its listing in the Claude marketplace, the Remesh connector securely links your Remesh workspace to Claude so that you can work across the full research loop. That loop has four stages in the listing's wording: "Design studies, recruit audiences, launch conversations, and explore results without leaving your workflow." Remesh is a research platform for structured conversations with hundreds of real participants at once, and the connector handles both the setup side (design and launch) and the results side (analysis and synthesis). Using it requires a Remesh subscription.